Members of a beekeeping co-op send in group order forms, and the rules never change: a quantity on every line, a pickup site chosen, totals that add up. The ordering tool asks Claude to write some checking code each time, so the check is rebuilt on every run.

Form validation is a deterministic operation, and in an Agent Skill (a directory with `SKILL.md` instructions and bundled files) such operations belong in a script. The author writes `validate_form.py` once, ships it with the Skill, and stops asking Claude to generate validation code. The instruction becomes a single line:

```markdown
Run `validate_form.py` to check the order form
```

A pre-made script is more reliable than generated code and gives consistent behavior across uses. It also saves time, since nothing has to be generated, and saves tokens, since Claude runs it through bash and only the output enters context.